**One channel, settings from several places**

In a single Slack channel, the instructions might be set organization-wide in claude.ai, the workspace might turn Claude off, and the channel might pick the model. Verifying policy means seeing the result of all three levels together with the level responsible for each value. The Claude Tag API provides this: it combines channel, workspace and Slack defaults (the organization-wide values) and labels each value's origin. It is in beta and open only to Claude Enterprise organizations.